Automating complex security workflows and turning exposure intelligence into continuous action is what one Claude Marketplace listing claims, and the product it describes is Tenable Hexa AI. A second listing promises visibility and control in real time over every endpoint, which it attributes to Tanium Cloud. Accelerated outcomes through autonomous intelligence is the claim of a third listing, the one for CrowdStrike Charlotte AI.